**If I changed several things between two calls, will Claude's cache diagnostics list every difference?**

It describes the first point of divergence, not a full list. Setting `diagnostics.previous_message_id` on a Claude API request triggers three steps. The API rebuilds the fingerprint (a set of hashes and token-count estimates) for the new request. It compares that with the fingerprint stored under the response `id` you supplied. It then attaches a `diagnostics` object to the response describing where the two first diverged.

The stored fingerprint exists only if the earlier request also included the `diagnostics` object. With several changes in play, fix the divergence that is reported, keep passing the previous response's `id` on each turn, and read the next result to see whether another divergence appears.